Two teammates compare notes and think they have separate bugs. Priya's chat panel in VS Code says Claude Code didn't finish starting, while Owen's Agent SDK application logs something about subprocess initialization.

Both are seeing the same Claude Code startup timeout, worded according to where it appears. In a VS Code conversation it begins `Claude Code didn’t finish starting in time`; extension v2.1.304 through v2.1.335 began it with `Claude Code did not finish starting`. In the extension's output logs, on its sign-in screen and in an Agent SDK application, it begins `Subprocess initialization did not complete within`, then gives the time limit and what Claude Code reported:

```text
Subprocess initialization did not complete within 60000ms. Claude Code did not answer the initialize request and reported no SessionStart or Setup hook running. Slow plugins, MCP servers, hooks that Claude Code does not report, disks or network can each cause this.
```